A freelancer built a meeting-notes tagger by calling Anthropic directly. A new client likes the demo but runs its AI projects through Microsoft's platform and asks whether the same model is offered there. The freelancer has started sketching a rewrite around a different model.

That switch is unnecessary. Claude Haiku 5.5 is available both on the Claude API and on Microsoft Foundry, and the model ID is identical on the two:

| Platform | Model ID |
| :---- | :---- |
| Claude API | `claude-haiku-5-5` |
| Microsoft Foundry | `claude-haiku-5-5` |

These are two of seven supported platforms. The other five are Amazon Bedrock, Amazon Bedrock (bedrock-runtime), Claude Platform on AWS, Claude Models on Google Cloud (Google managed) and Claude Models on Google Cloud (Anthropic managed). The ID is not the same everywhere: both Amazon Bedrock options use prefixed IDs.